A coding agent that works on Solidity contracts can get skills for that language from a plugin in the Claude marketplace. The skill on offer there deals with how much a contract pays for storage. The plugin that supplies it is called Solidity Workbench, and its page is claude.com/marketplace/plugins/solidity-workbench, where it can be added to Claude.